**Design note: headings for an internal record of a Claude Enterprise MCP tunnel**

Our team will keep one short record for each MCP tunnel that we run in Claude Enterprise. This note proposes three headings and explains what belongs under each.

*Network.* A tunnel's network requirements span hostnames, ports and forward proxy settings, so the record gets one line for each of those three. Two limits on the MCP server side go beside them. The tunnel's proxy reaches MCP servers over IPv4 only, and it connects only to addresses in an allowed range. By default only the RFC 1918 private ranges are allowed, though another range can be added. Any address outside the allowed ranges produces the log message `IP validation failed`.

*Release.* Each MCP tunnel release is listed with versions and digests. The record holds both for whatever is deployed, whether the install uses Helm on Kubernetes or Docker Compose on a Linux host. It also counts tunnel clients, meaning each pod or host that runs the tunnel stack. A tunnel accepts 4 at a time, but we run 3 at most across all clusters and hosts, because a change can add one.

*Setup history.* Setup is not limited to a single attempt: running it again is one of the setup repairs for a Claude Enterprise tunnel. The record notes each run and any setup token created for it. A setup token, which an Owner or Primary Owner creates in claude.ai, lets the setup component add, view and revoke the tunnel's certificate authorities. An Owner revokes it after setup. A tunnel can have 20 setup tokens, and each one counts until it's revoked, even once it has expired.